**Self-check: four questions on the Claude API's Rust SDK**

Answer each question before reading on. All of them concern the `anthropic` crate, Anthropic's official Rust SDK, which is in beta.

**1. `cargo add anthropic` selected a 0.0.x version. Is that an early build of the official SDK?**
No. It is a community crate whose interface differs, and the official line starts at 0.1.0. The selection means that the toolchain or the project's `rust-version` is too old. Run `cargo remove anthropic`, update whichever is behind, and add the crate again.

**2. A setter for a nullable field receives a Rust `Option` that happens to be `None`. You don't want to wipe a stored value. Which method do you call?**
Call `.or_unset()`, from `anthropic::OptionExt`, which omits the field when the value is `None`. Its counterpart `.or_null()` transmits `null`, and that often clears what was stored.

**3. You hold `params` for a `claude-opus-5-6` message and want its token count. Must you rebuild the request?**
No. Convert what you have: `client.messages().count_tokens(MessageCountTokensParams::from(&params))`.

**4. A request may be refused, meaning the model declines to answer, and you want a second model to take over. Which SDK middleware do you install?**
None exists in Rust. Use server-side `fallbacks`. If you deploy on a platform that lacks that feature, detect the refusal in your own code, for instance by matching `message.stop_reason` against `Some(StopReason::Refusal)`, and send the request again to the fallback model yourself.